Dana is a solo founder with two jobs for Claude Code. One is digging through a pile of server logs, where she only wants the conclusion. The other is a release routine she wants to watch and correct as it goes.

Anthropic's June 18, 2026 article "Steering Claude Code" gave a test for this choice. Use a subagent, an assistant running in its own isolated context window, when a side task like deep search, a log analysis pass or a dependency audit would clutter the main conversation with intermediate results that won't be referenced again. Use a skill, a set of instructions loaded when invoked, when the procedure should play out inside the main thread so each step can be seen and steered. Dana's log dig fits a subagent, and her release routine fits a skill.